`speed` is a parameter of Messages in the Claude API, and `usage.speed` is the field of the same name under `usage`. The Anthropic CLI (`ant`) added both in version 1.42.0, released on 2026-10-15. They arrived together in a single API entry, which was the only feature listed for that version.